Late on a Friday, Oleksandr, a contractor setting up monitoring for a museum's Claude organization, wants proof that his receiving system accepts what is sent to it. He expects to try several times while he adjusts things on his side.

The beta Claude API offers a test for a telemetry destination, which is an OpenTelemetry destination registered for the organization:

```
POST /v1/organizations/telemetry_destinations/{destination_id}/test
```

The call sends one test span, named `anthropic.test`, to the destination with its registered headers and reports the destination's answer. The span goes out once and without retries, so each call is a single attempt. Oleksandr can search his system for `anthropic.test` to see whether it arrived. He should wait 10 seconds between tests of one destination, because a request that comes sooner may be answered with status 429.